Two cofounders have finished a round of conversations with restaurant owners, and both feel the results look great. Neither is sure that feeling can be trusted. For a batch of customer interviews, Anthropic's Founder's Playbook describes two steps. First, the founders run the full set of interview notes through Claude Cowork, which the guide recommends for knowledge work that pulls from many sources and produces something finished. Its job here is to surface recurring themes, contradictions, and the strongest signals in both directions, for and against the hypothesis. Second, they take that synthesized output back to Claude and ask it to flag where their own read of the data might be pattern-matching to what they want to hear rather than what is actually there.